**Q: Where can I get the technical details on how Clio is built and evaluated?**

Anthropic's research paper on Clio is the place to look. Clio is Anthropic's system for aggregated, privacy-preserving analysis of how its products are used, and the paper gives detailed information on its architecture and on Anthropic's privacy evaluations of it. The same paper also describes the different version of Clio that Anthropic uses to improve its safety systems. That version matters to readers interested in privacy, since results from safety-focused runs can be linked back to individual accounts and are viewable only by a small number of authorized staff.